Nadia, a research software engineer, treats old coding conversations on her laptop as a notebook and returns to them months later. An email announces that her Claude Enterprise organization is moving from the chat-only HIPAA configuration to the unified HIPAA configuration.

She should back up that local work before the Primary Owner applies the change. Afterward, members' computers can permanently delete three kinds of items: sessions in the Code tab of Claude Desktop, Cowork (local mode) tasks from Claude Desktop, and Claude Code transcripts and prompt history. The deletion affects items that have been idle for 30 days, or for the cleanup period that the organization set.

Waiting until after the move is risky, because deletion can start within minutes of the app next opening. Export of Cowork and local sessions also becomes unavailable once the configuration is applied.